To animate a shipping label while Claude fills it in, a developer at a print-on-demand shop wrote a function that guesses missing quotes and closing braces on half-finished JSON. It breaks on nested values.

The label fields are the `input` of a `tool_use` block, which the Claude Messages API streams as `input_json_delta` events holding partial JSON strings. Anthropic's Python and TypeScript SDKs have streaming helpers that give access to the parsed `input` incrementally, while it is still streaming, so the repair function can go. Another option is a library such as Pydantic, which can do partial JSON parsing on the accumulated strings.

The preview may fill unevenly: by default the API buffers each key and value until it is complete, and a strict tool call's input might arrive all at once at the end. The label should be submitted only when the stop reason is `tool_use`.